Before an organization gets nonprofit pricing on Claude, it has to prove that it is a nonprofit. For a Claude Team plan, that check is a short form with a 2–3 minute process; for Enterprise pricing, the route is Anthropic's sales team. The partner that runs the validation, and the one to contact if it goes wrong, is Goodstack.